**I thought Amazon Bedrock passes a Claude user profile ID along without looking at it. Is that right?**

Not quite. On the requests that can carry a user profile ID, Amazon Bedrock rejects a malformed ID with a `400`. The ID identifies the end customer behind a request, and on Bedrock it goes in the request body. If one of those requests starts failing with a `400` after you add the ID, check that the value wasn't mangled on the way. What Bedrock doesn't give you is proof of a match: a request can succeed even though that success doesn't confirm the ID belongs to one of your user profiles. Claude Models on Google Cloud (Google managed) also returns a `400` for a malformed ID.